Only some patent claims are licensed by a claude-code-playground contributor: those the contributor can license and that the contribution necessarily infringes, by itself or combined with the Anthropic product (the "Work") it was submitted to. For those claims, Anthropic, PBC and recipients of its software may make, have made, use, offer to sell, sell, import and otherwise transfer the Work. The grant is perpetual, worldwide, non-exclusive, free of charge and royalty, and irrevocable apart from an exception stated in the same clause. It appears as Section 3 of the Individual Contributor License Agreement v2.2.